**Finding the auth boundary and the chat adapter in the Chat SDK quickstart**

Anyone securing the research analyst in `managed-agents/chat-sdk` (anthropics/claude-quickstarts) starts with its auth boundary, a function named `getUser` that accepts all callers in its demo form. Someone moving the analyst to another chat surface swaps a few lines in the file where the Chat SDK instance and its web adapter are set up, after setting up that platform's app. Both tasks lead to the same place in this Chat SDK × Claude Managed Agents app, which also holds the message handler: `src/bot.ts`.